A seventh-grade teacher wants all three of his groups to do the same investigation questions, and he wants his own notes on likely trouble spots kept apart from what students read. The `k12-lesson-differentiation` skill in anthropics/k12-teacher-skills structures science tasks that way in `differentiation.json`. The keys `shared.t1` through `tN` hold the investigation and CER (claim, evidence, reasoning) tasks shared by all tiers, one task per key. Each task has two facets:

```
{teacher: "the difficulty and what to watch for, as a plain sentence", student: <the task>}
```

The `teacher` part is a plain sentence on the difficulty and what to watch for, and the `student` part is the task itself. Worksheets pull tasks one at a time with `{"type": "from_shared", "key": "tN", "label": "N"}`, so the task text is identical on all three tiers and never re-typed.